List Connector Request Blocks is an endpoint of the Claude API, called as `GET /v1/organizations/connector_request_blocks`. It returns the Connector Request Blocks of an organization, each of which stops members from asking for one directory connector in claude.ai. Results are ordered with the most recently set block first. The endpoint belongs to the Connectors API, which is in beta and is offered only to Claude Enterprise organizations.